Marisol runs operations at a logistics company that has just deployed Claude. Department heads keep asking her how much they may hand over: should Claude file the weekly carrier summary unsupervised, or must someone check every line forever?

A Claude rollout across an organization answers this step by step for each workflow. Marisol lists the steps and assigns every one to admins, to champions (enthusiastic adopters who build for their teams), or to Claude running by itself. The split is then adjusted on evidence. If the carrier summary proves reliable, Claude takes on a larger share of it. If mistakes turn up in, say, the rate comparison, a person takes that step back. She sets the boundary now and expects to move it as results come in.